**Q: Claude Fable 5.1 passes nearly every case in our coding tests, and so does a cheaper Claude model. Is there a reason to keep paying for Fable?**

If both models really do saturate the workload, meaning they solve nearly all of it, the cheaper one wins. Extra capability has almost nothing left to improve, so price decides. Anthropic measured this on one coding subset that Claude Fable 5.1 and the model one tier below it both largely saturate: the lower model, at its default effort, matched Claude Fable 5.1 for a fraction of the cost.

Confirm the saturation on your own Claude API traffic first. Compare cost per completed task, and check the hardest tenth of the work, since typical tasks make every model look similar.